Copies of your API requests and responses may be kept after an organization on Claude Platform on AWS gains access to the Enterprise Frontier Safeguards beta. This affects workspaces set to retain data, whether the destination is your own bucket or Anthropic-managed storage. Reconfiguring the organization or a workspace afterward leaves existing copies in place. Unless Anthropic flags a copy for your review, your team can read it only by connecting Safety Case and Transcript storage.